**Where does the "don't auto-resize" option go in the JSON? Inside `source`, or at the top of the request?**

Neither. In a Claude Messages request, the option belongs on the image content block, in a `transformations` object that is a sibling of `type` and `source`:

```json
{
  "type": "image",
  "source": { "type": "base64", "media_type": "image/png", "data": "..." },
  "transformations": { "oversized_image": "error" }
}
```

Here `source` carries a base64-encoded PNG, and `"oversized_image": "error"` opts this one image out of automatic resizing. If the image is too large for the model to take without resizing, the API rejects the request. The `transformations` field is optional; a block without it is resized automatically when it is oversized.